**Q: I'm reviewing an MCP server where the first pages of `resources/list` have a long TTL and the last page has a short one. I assumed the value had to match across pages. Is this a bug?**

It's allowed. The Model Context Protocol (MCP) specification, version 2026-07-28, says servers MAY return different `ttlMs` values on different pages of a paginated list. `ttlMs` is the hint, in milliseconds, for how long a client may consider a result fresh. The pattern you found is the typical example: a longer TTL for the early pages of a stable list and a shorter TTL for the final page.

Two rules still apply. Every `ttlMs` value a server provides MUST be `>= 0`, and the field that does have to match across all pages of a list request is `cacheScope`.